Every time Tomás, an account manager, asks Claude to email a client or move a meeting, it stops and waits for his confirmation. He looks for a way to approve these actions permanently and finds none.

His company is on a Team plan and added Claude's Microsoft 365 connector before November 9, 2026. For Team and Enterprise organizations in that position, a default limit stops users from choosing Always allow, the setting that lets Claude act without asking, for 11 write tools. These tools send email or Teams messages, create, change, delete, or respond to calendar events, or set automatic replies. In chat and Cowork, Tomás therefore confirms each use. Anthropic will remove the limit on or after December 9, 2026. Organizations that have enabled HIPAA aren't part of this change.